**How Claude Code assembles CLAUDE.md instructions**

A `CLAUDE.md` file is a markdown file of persistent instructions for Claude. `CLAUDE.local.md` is its private counterpart for personal per-project preferences, which you add to `.gitignore`. Claude Code finds these files by their position relative to the working directory, the directory where you start the session.

At launch, Claude Code loads both files from the working directory and from the directories above it. One location is left out of that check: the filesystem root. A `/CLAUDE.md` file is skipped when Claude Code checks parent directories, so a session started in `/app` should keep its instructions in `/app/CLAUDE.md`.

The files that Claude Code discovers do not replace one another. They are concatenated into context, and two ordering rules decide the sequence:

1. Across the directory tree, content runs from the highest directory down to the working directory. Instructions nearest to where you launched Claude are read last.
2. Inside a single directory, `CLAUDE.local.md` is appended after `CLAUDE.md`. Your personal notes are the final thing Claude reads at that level.

Files below the working directory follow a different schedule. Claude Code discovers `CLAUDE.md` and `CLAUDE.local.md` in subdirectories but does not load them at launch. Each one enters context once Claude reads, writes, or edits another file in that subdirectory. Reading here includes viewing a file with a Bash command that counts as a read, such as `cat` or `head` on a single file.